**Questions and Answers: Oneteam in the Claude Marketplace**

**What is Oneteam?**
By its own description, Oneteam is a modern Employee Experience platform. Its stated purpose is to connect, train and retain the people who represent a brand every day. It is listed in the Claude marketplace with a connector, a set of tools through which Claude works with the platform.

**What does Oneteam say the connector is good for?**
Oneteam names four uses: onboarding new hires, keeping frontline teams informed, spinning up training, and turning platform data into clear reports. It presents all four as work that is done from the conversation with Claude.

**How does the connector support accurate reports?**
A reporting guide is built in, and it appears in the tool list as `get_reporting_guide`. Oneteam's claim is that this guide walks Claude through multi-step report flows "so summaries stay accurate."

**Can Claude see an organisation's documents in Oneteam?**
Claude can browse every document folder. The folders arrive as a flat list in which each one is labelled with its path, and the tool for this is `list_document_folders`.

**Can Claude add to the knowledge base?**
Yes. The `create_document_page` tool lets Claude create knowledge-base pages, and two input formats are accepted: Markdown and HTML.

**How might these pieces be combined?**
A team lead preparing for new hires could ask Claude to list the document folders to see what already exists, and then have it turn a Markdown welcome text into a knowledge-base page.